Following a coworker's chat message, Diego tries to inspect a plugin that supposedly ships with Claude Code. He types the ID from memory into `claude plugin details`, and Claude Code replies that it can't find it.

A plugin ID that ends in `@builtin` names one of the plugins built into Claude Code. When `claude plugin details` receives such an ID and doesn't find that plugin, it prints a message tailored to built-in plugins in place of the usual not-found text:

```text
Plugin "<name>@builtin" not found. To see the built-in plugins, run `claude plugin list`, or /plugin in a session.
```

Diego has two ways to find the real name. From his shell he can run `claude plugin list`, whose `Built-in plugins:` group requires Claude Code v2.1.332 or later. Inside a session he can open `/plugin`.